# Q&A: "I ran `ant auth login`, so why is my old API key still in use?"

**Question.** Earlier today I exported a Claude API key in my terminal. Then I signed in with the `ant` CLI, chose a workspace, and sent a message from the same terminal. I expected my sign-in to be used. What happened?

**Answer.** The exported key took priority. Once `ant auth login` completes, both the Anthropic SDK and the `ant` CLI pick up your signed-in credentials with no further setup, with one exception: the environment variable `ANTHROPIC_API_KEY` is set. You set it when you ran something like this:

```bash
export ANTHROPIC_API_KEY="sk-ant-..."
```

The SDK and the CLI both read that variable automatically, and an `export` holds for the current shell session. Your terminal still had it.

Your sign-in steps were correct. `ant auth login` opens the browser, and on a first sign-in it has you pick an organization, when you belong to several, followed by a workspace.

To use the sign-in, clear the variable in that shell and send the message again:

```bash
unset ANTHROPIC_API_KEY
ant messages create \
  --model claude-opus-5-6 \
  --max-tokens 1000 \
  --message '{
    role: user,
    content: "Suggest a name for a hiking club."
  }'
```

`ant messages create` sends the message to Claude and prints the JSON response in the terminal. The command is written identically for either credential, so nothing in it tells you which one applies; check whether `ANTHROPIC_API_KEY` is set. A key also doesn't replace the tool itself: anyone running this command with an API key still has to install the CLI first.